**Q: What sort of thing belongs in the middle tier of the hiring-screener rubric, the one that separates one qualified applicant from another?**

A: That tier is called should-have. In the rubric used by the hiring-screener skill in Anthropic's Small Business plugin, should-have criteria are the weighted, scored items that produce the ranking. Four examples are given: years doing comparable work, specific systems or equipment, scale handled, and supervisory experience where the role includes it. The last one carries a condition, so experience leading people counts as a should-have example for roles that actually involve supervising.